The maker of a car-wash booking text bot has no per-request logs and no timestamps, only a count of how many Claude API calls went out over a period. She still wants a rough idea of how often a cached prompt would be reused.

With only aggregate volume, the prompt-cache hit rate can be approximated by assuming Poisson arrivals: hit rate ~ `1 - e^(-lambda·TTL)`. Here lambda is requests per second and TTL is the cache entry's lifetime, in seconds to match.

```python
import math

def approx_hit_rate(requests, period_seconds, ttl_seconds):
    lam = requests / period_seconds
    return 1 - math.exp(-lam * ttl_seconds)
```

If lambda times TTL equals 1, the estimate is about 63%; at 3 it is about 95%. This is the fallback for when nothing finer exists. Logged timestamps allow a simulation on real traffic, and logged `response.usage` turns the estimate into a measurement.